A developer is wiring a help form into her company's CRM so that each submission opens a support ticket. She wonders which values to send and whether she must produce the ticket number herself.

The matching Salesforce object is `Case`, and she does not supply the number. The API reference of the salesforce-api skill, in the salesforce plugin of anthropics/claude-tag-plugins, marks `CaseNumber` as auto-generated. The other common fields it lists are `Subject`, `Description`, `Status`, `Priority`, `Origin`, `Type`, `Reason`, `AccountId`, `ContactId`, `OwnerId`, `IsClosed` and `IsEscalated`.

Creating a record is a `POST` whose body is a map of fields:

```
POST /services/data/v66.0/sobjects/Case
{"Subject": "Cannot log in", "Description": "Sent from the help form"}
```

The response is `{id, success, errors}`. To show the customer the ticket number, she then reads the record:

```
GET /services/data/v66.0/sobjects/Case/{id}?fields=CaseNumber,Status
```